# Troubleshooting: web tools stop working after an admin changes Claude Console settings

The **Capabilities** page of the Claude Console holds organization-wide settings for web fetch and web search. A change there can alter results even when your code is untouched.

### A Messages API request with the web fetch tool returns a 400 error
An organization admin may have turned web fetch off, which has been possible since October 20, 2026. In that state, a Messages API request fails with a 400 error if it includes the tool. Remove the tool from the request, or ask an admin to turn web fetch back on.

### A Claude Managed Agents session gets an error result from `web_fetch`
The same switch can be the cause, but it shows up differently here. With web fetch off, the error result goes to the agent as the outcome of its `web_fetch` call.

### The agent cannot fetch a URL that its own `allowed_domains` list permits
While web fetch is on, admins can set allowed or blocked domains on the Capabilities page. In Claude Managed Agents, a URL has to pass two checks: the organization's list, and the `allowed_domains` or `blocked_domains` list on the agent's `web_fetch` tool. Look at redirects too, because a URL reached through a redirect faces both checks.

### The agent sees fewer search results than expected
Claude Managed Agents sessions have followed the **Allow web search** setting since October 6, 2026, and the organization's web search domain restrictions since October 14, 2026. A result reaches the agent only when the organization's restrictions and the `allowed_domains` or `blocked_domains` list on the `web_search` tool both allow it. Compare the two lists to find which one excludes the domain.